Streamed tool input sometimes turns out to be JSON that the Claude TypeScript SDK cannot parse, and the loop over the beta tool runner (`client.beta.messages.toolRunner` with `stream: true`) rejects. The remedy is to send the turn again through a new runner created from `runner.params`. Telling the model about the failure is not possible here: the `tool_use` block was left incomplete, which leaves no `tool_use_id` for an `is_error` result to answer.